**Q: New to Managed Agents here. I sent an outcome definition to my session, and now the evaluation events mention some ID I never created. Where does that come from?**

The server generates it. After you send a `user.define_outcome` input event, the session's event list (the beta endpoint `GET /v1/sessions/{session_id}/events`) contains an echo event with the same type, `user.define_outcome`. The echo copies your `description`, which states what the agent should produce, and adds `outcome_id`, an ID beginning with `outc_`. That value is the link to everything that follows: the later `span.outcome_evaluation_*` events reference it, and so does the session's `outcome_evaluations` list. Read `outcome_id` from the echo and use it to match evaluation events to the outcome you defined. The echo's `processed_at` tells you when the outcome was accepted.